**The Compliance API toggle in Claude Enterprise**

The Compliance API toggle turns the Claude Compliance API on or off for a Claude Enterprise organization. It is located in Organization settings > API, and only the Primary Owner can use it. Access to that page differs by role: Owners can see the page but are not shown the toggle, and Admins don't see the page at all.